**Who can set a marketplace default by API**

A Claude Platform (Claude Console) organization cannot set a plugin marketplace's default installation setting through the Claude API, and neither can an organization that has turned on HIPAA readiness. The capability is reserved for Claude Enterprise organizations. It comes from the Update Plugin Marketplace endpoint, and the same availability rule holds for the whole API that the endpoint belongs to, the Plugins API.